# Briefing: How an ICP Description Shapes Apollo Prospecting Results

The `/apollo:prospect` skill in the partner-built Apollo plugin for Claude Code and Cowork works from one input, a plain-English ideal customer profile (ICP). The details in that description become search filters at the start of a run and scoring criteria at the end.

**Minimum content.** A usable ICP names a title or role and adds an industry or a company size. If the description is too vague, the skill has Claude ask 1-2 clarifying questions before any search begins. A request for "heads of marketing at e-commerce companies in Europe" meets the minimum, since it has both a role and an industry.

**Details about the company.** Four kinds of detail become company filters:

- industry or vertical keywords become `q_organization_keyword_tags`
- employee count ranges become `organization_num_employees_ranges`
- company locations become `organization_locations`
- named domains become `q_organization_domains_list`

**Details about the person.** Three kinds become person filters: `person_titles` holds job titles, `person_seniorities` holds seniority levels, and `person_locations` holds where the people are. Location therefore has two fields, one for the company and one for the individual.

**How leads are graded.** Each lead in the final table gets an ICP Fit rating based on four criteria: title, seniority, company size and industry. Matching all four earns Strong, matching 3 of 4 earns Good, and matching 2 of 4 earns Partial. A lead with the right title, seniority and industry at a company outside the requested size range would be rated Good. Location serves as a filter but is not among the four scoring criteria.